**How to Plan a Claude Enterprise Rollout**

Claude Enterprise is Anthropic's plan for deploying Claude to an organization's employees. These steps organize the planning.

1. **Count seats.** The minimum is 20, with an annual commitment. Each seat is US$20 per month plus tax, billed annually.

2. **Budget for usage separately.** Anthropic charges usage at API rates, according to what the team uses. Usage limits apply, and both price and plans are subject to change at Anthropic's discretion. Spend controls and usage analytics and reporting are among the admin controls that Anthropic lists.

3. **Plan identity and access.** The relevant controls are single sign-on (SSO/SAML) and domain capture, directory sync (SCIM), and role-based access control.

4. **Review compliance and oversight features.** Anthropic lists SOC 2, ISO 27001, GDPR and CCPA compliance, a HIPAA-ready offering, a Compliance API, data retention controls, and audit logs and OpenTelemetry monitoring. For now, audit logs and data retention controls are available on Claude Enterprise only.

5. **Choose which tools to connect.** Linking Gmail, Google Drive, Slack and other tools gives Claude context from across the company's stack. Staff can also use Claude directly inside Microsoft 365 or with Google Chrome.

6. **Decide where engineers will use Claude Code.** This coding product lets teams build, debug and ship using natural language, and it works from the terminal, an IDE, Slack or the web.